Three teams share one AWS account at the game studio where Jonas is the platform administrator. When he retires a stale Claude agent, he wants to send a note to whichever team made it, and so far he has guessed the owner from the agent's name.

The agent object returned by the beta Archive Agent endpoint of Claude Managed Agents on Amazon Bedrock (`POST /anthropic/v1/agents/{agent_id}/archive`) includes a `created_by` field. In Anthropic's example response it identifies an AWS IAM role:

```json
"created_by": {
  "arn": "arn:aws:iam::111122223333:role/ExampleRole",
  "role_id": "AROAEXAMPLEID",
  "type": "role_actor"
}
```

The `type` is `role_actor`, `arn` holds the role's Amazon Resource Name, and `role_id` holds the role's ID. Jonas reads the role name at the end of `arn` and matches it against his own list of team roles. The separate `execution_identity` field names a different role in that example.